**Memorizing subcommands isn't my strength. My server runs bash and my laptop runs fish, so can `ant` autocomplete in both?**

Both are covered. The `ant` CLI for the Claude API ships completion scripts for four shells: bash, zsh, fish, and PowerShell. You generate a script with `ant @completion` followed by the shell name, then install it for that shell.

On the bash server, write it to the completion directory:

```bash
ant @completion bash > /etc/bash_completion.d/ant
```

On the fish laptop, the destination is under your home directory:

```bash
ant @completion fish > ~/.config/fish/completions/ant.fish
```

The file names differ, with plain `ant` for bash and `ant.fish` for fish.